**The `PermissionError` guard before a custom tool runs**

`PermissionError` is raised by the `run` function of the Python reference client for Claude Managed Agents async tools when an `ask` call isn't in `approved`. That set holds the IDs of calls this client allowed itself. The exception is caught in the same function and goes back to the agent as an error result, so the tool's code never executes. A confirmation sent by someone else can't pass this check. `run_custom_tool` stands for the developer's own code.

```python
try:
    if call.evaluated_permission == "ask" and call.id not in approved:
        raise PermissionError("this client didn't approve the call")
    text, is_error = run_custom_tool(call) or "(no output)", False
except Exception as error:
    text, is_error = f"{call.name} failed: {error}", True
```